**Reading the output "Claude stopped early: max_tokens"**

The printed line `Claude stopped early: max_tokens` means that Anthropic's Python example loop for async tools has ended and has left the latest response out of `messages`. Raising `max_tokens`, which the program sets to 1024 in its Claude Messages API request, is the fix for this case. The same exit occurs for every response that neither asks for tools nor ends the turn. The field behind the decision is `stop_reason`, and only `tool_use` and `end_turn` pass the check.